**Update Bundle Domain (Claude Tag API, beta)**

Update Bundle Domain changes an existing Bundle Domain, which is an entry that allows or blocks requests for a Claude Tag Bundle. The Bundle Domain keeps its identifier. Any field left out of the request is unchanged, and this holds inside `match` as well. A request that changes `action` must also send `ports`, `methods`, and `path_patterns`.

```http
POST /v1/organizations/claude_tag/bundles/{bundle_id}/domains/{domain_id}
```